A switch statement with branches for `unrestricted`, `restricted`, and `banned` still needs a default branch, because Anthropic can introduce new values on Claude API user profiles. That default should run the same logic as `restricted`, the status meaning that at least one enforcement action is open on the end customer's profile and none of them is a ban. It shouldn't fall through to either of the other two. The field this fallback applies to is `enforcement_status`.